A contractor named Idris has inherited a billing service that he has never seen. He wants Claude Code to help him understand and fix it, but he wants a say before files change or commands run.

Manual mode suits him. It's the Claude Code permission mode recommended for sensitive work and unfamiliar code, and its config value is `default`:

```bash
claude --permission-mode default
```

In Manual mode, Claude Code stops and asks before most actions that edit files, run shell commands, or reach the network. On Idris's computer, what runs without a prompt is limited to file reads inside his working directories and actions such as starting a subagent. Claude can therefore read through the project freely, while most edits and commands wait for his answer. The word is "most", so a prompt isn't promised for every single action.